**Q: First time writing an MCP server in TypeScript. How do I add a tool to it?**

Call `server.registerTool` on your `McpServer` instance. In the TypeScript Model Context Protocol SDK it takes three arguments: the tool's name, a configuration object, and an async handler that runs the tool. Here is the forecast tool from the MCP weather example server:

```typescript
server.registerTool(
  "get_forecast",
  {
    title: "Get Weather Forecast",
    annotations: weatherToolAnnotations,
    description: "Get weather forecast for a location.",
    inputSchema: z.object({
      latitude: z.number().min(-90).max(90).describe("Latitude of the location"),
      longitude: z.number().min(-180).max(180).describe("Longitude of the location"),
    }),
    outputSchema: forecastOutputSchema,
  },
  async ({ latitude, longitude }) => {
    // fetch the forecast and return the result
  },
);
```

`inputSchema` describes the arguments that the handler receives. `forecastOutputSchema` is a `z.object` schema for the returned data, and `weatherToolAnnotations` is an object of hints for hosts, such as `readOnlyHint: true`.